A bike-share operator's agent needs a Go geofencing library published at `go.example.com`, a host the team trusts. The fetch fails, and the engineer sees two possible remedies without knowing which applies.

In a Claude Managed Agents (beta) cloud sandbox with `limited` networking, modules from hosts outside Anthropic's list of well-known public ones get only cached versions from `proxy.golang.org` and a 404 from `sum.golang.org`. The cache decides the remedy.

If the version is already cached, only the checksum lookup fails. No allowlist change is needed, and the agent runs:

```bash
go env -w GONOSUMDB=go.example.com
```

If it is not cached, add `go.example.com` to `allowed_hosts`, plus any other host that stores the module's code. Then, in each session, have the agent run this before fetching:

```bash
go env -w GOPRIVATE=go.example.com
```

Both settings stop Go from verifying the module against `sum.golang.org`, so use them only for hosts you trust.